`hooks`, `mcpServers`, and the other keys that declare components in `plugin.json`, a plugin's manifest, have two requirements in the Claude plugin directory. They must be spelled exactly as the plugins reference spells them, and they must stay out of the `experimental` object. A manifest that breaks either requirement is blocked from submission until it is corrected and validated again in the developer portal.